`budget` on a Claude Managed Agents scheduled deployment (beta header `managed-agents-2026-04-01`) takes the same object that a session accepts: `{type: "limit", max_list_cost: {amount, currency}}`. The `amount` is a string in cents, so `"500"` means $5, and `USD` is the only currency. Each time the cron schedule fires, the cap is copied onto the new session, which from then on behaves exactly like any budgeted session.

```json
"budget": {
  "type": "limit",
  "max_list_cost": {"amount": "500", "currency": "USD"}
}
```